A home-renovation estimator saves every Claude response to disk, and its author searches those files for any record of discarded reasoning. There is none, because without a certain beta header the Messages API drops `thinking` blocks silently and the reporting field is absent.

That field is `input_transformations`. It sits at the top level of the response body, as a sibling of `usage`. Sending this header turns it on:

```http
POST /v1/messages
anthropic-beta: thinking-binding-controls-2026-08-01
```

With the header, every response from a thinking-capable model carries the field. Its value is `[]` when nothing was dropped and nothing failed, and otherwise it holds one entry per affected block. An empty array is therefore a clean result, while a missing field tells the estimator's author nothing about whether models with preserved thinking, such as Claude Fable 5.2, kept the reasoning.